Time off is the subject of all four tool names listed for one HR connector in the Claude marketplace. The names are `submit_time_off_request`, `cancel_time_off_request`, `get_time_off_requests` and `get_time_off_summary`. They make up the tools list of the isolved People Cloud connector, whose description says that employees can check time off balances and submit requests from inside Claude, using only data that their role is authorized to see.